An eight-digit value like `20251013` in a Skill entry is a date, and dates are how Anthropic versions the Agent Skills it manages for the Claude API. Because those pre-built Skills receive new versions whenever they are updated, an application that wants unchanging behavior should name one exact version. Custom Skills use a different scheme, with auto-generated IDs such as `skver_01AbCdEfGhIjKlMnOpQrStUv`. Either kind of value goes in the `version` field under the Messages API `container`.